**Q: Can I use `scheduled_task_id` to find every remote session a Cowork scheduled task touched, via the Claude Compliance API?**

Not reliably. On remote sessions in Claude Enterprise organizations, `scheduled_task_id` (prefix `trig_`) is the ID of the task whose run started the session, and that task might no longer exist. A run that continues an existing session leaves the value unchanged. The field is `null` when no task is recorded, even if a task started or ran in the session.

`GET /v1/compliance/apps/sessions/remote` also has no `scheduled_task_id` filter, so you can't request sessions by task. No session field carries the task's name or schedule either, so the ID is the only task detail you get.